**Review comments on a TypeScript helper for Security posture controls**

A pull request adds this function, which processes the `controls` array from the Compliance API's Security posture results:

```typescript
function summarize(controls, settingsByName, buckets) {
  const bySetting = new Map(controls.map((c) => [c.setting_name, c]));
  for (const [name, c] of bySetting) {
    const ok = c.current_value === c.desired_state;
    buckets[c.section].push({ ok, setting: settingsByName.get(name) });
  }
}
```

**Line 2 loses controls.** `setting_name` is not unique: two controls can read the same effective-settings entry, and controls that read none have `null`. Iterate over the array itself.

**Line 4 computes a result that the API already supplies.** Each entry has `status`, the reason for the result, and `rating`, the result that follows from it. A control can show "Off" against "On" with status `failed_check_accepted_risk` and still be rated `passed`. The comparison also breaks on `null`: `current_value` is `null` for manual controls or when no value was read, and `desired_state` is `null` when the organization has no recommended value.

**Line 5 assumes known sections.** There are 10 `section` values, among them `data_privacy`, `capabilities`, and `healthy_adoption`, and more can be added. An unfamiliar value needs its own bucket.

**The lookup can miss.** Finding `setting_name` among the `name` values of the same organization's effective settings is the right way to compare values in code, but it may find no entry.

```typescript
function summarize(controls, settingsByName, buckets) {
  for (const c of controls) {
    const setting =
      c.setting_name === null ? null : settingsByName.get(c.setting_name) ?? null;
    (buckets[c.section] ??= []).push({
      id: c.id, status: c.status, rating: c.rating, setting,
    });
  }
}
```